A reviewer who did not watch a binder design run still has to judge its results. For that reader, control numbers should sit next to design numbers, and each part of the report should finish by saying what it does NOT establish. These rules come from the dossier template of binder-gauntlet, the de novo miniprotein binder skill in the anthropics/life-sciences repository on GitHub, which delivers its report as a markdown dossier accompanied by a CSV covering each design.